**Worked example: planning a 7th grade math lesson in Claude for Teachers**

Anthropic illustrates Claude for Teachers, its free offering for US K-12 educators, with this sample prompt:

> Plan a 45-minute 7th grade math lesson on solving two-step equations. I teach from Illustrative Math and my students have mastered one-step equations. Create student materials that include a do-now, worked example, and exit ticket. Prepare a presentation I can give in class tomorrow.

**What the prompt supplies.** It states the lesson length, grade, topic, curriculum and what students already know, and then it names the materials to produce.

**Where the grounding comes from.** Educators can connect to Learning Commons, which gives Claude access to academic standards across all 50 states and grounds lesson plans in evidence-based curricula. For lesson planning, Claude draws on Learning Commons for state standards and on materials from Illustrative Mathematics and OpenSciEd.

**New plan or existing file.** A teacher can create a fresh lesson plan, as this prompt does, or update existing files on the desktop using Cowork.

**Who makes the decisions.** According to Anthropic, Claude drafts a lesson or quiz in minutes. The teacher then reviews the draft, adjusts it and decides what is right for the class.

**Related tools.** Anthropic presents two further products for this kind of preparation. With Claude Design, the teacher describes a handout, slide deck or worksheet, Claude builds a design draft, and the teacher edits and shares it. With Claude in Chrome, Claude reads pages on the web in Chrome, pulls out the needed information and compiles it, so the teacher does no copying and pasting.